**What the reader of an html-plan claim tree gets, and how it is written**

On an html-plan page each claim is numbered and has its own comment button. Tapping one expands it together with all the claims beneath it, closed parents display how many decisions they contain, and parents remain pinned during scrolling. The element behind this is `doc-claim`. Its author starts with the claim sentence in a `<p>`, which may contain `<code>` and `<b>`, and adds a single exhibit such as a mockup. A `doc-ask` or a `doc-note` goes next when one is needed, and nested claims come last.

```html
<doc-claim>
  <p>…</p>
  <doc-machine name="msg">…</doc-machine>
  <doc-ask>…</doc-ask>
</doc-claim>
```